**Q: cwc-makers `/maker-setup`: where does the code land, and how does it get there?**

It lands in a `build-with-claude/` directory under your current working directory. `/maker-setup` is the command in Anthropic's cwc-makers plugin that onboards a Code-with-Claude Makers Cardputer, and its first step tells Claude to get https://github.com/moremas/build-with-claude into that directory. When `git` is available, Claude uses `git clone`, or `git pull` if `build-with-claude/` already exists. The location depends on where you run the command, since the directory is created relative to the working directory. On a machine without `git`, the command has Claude download an archive of the same repo from GitHub into the same directory name.